**A status badge for a contract-review dashboard**

A legal-tech team has an agent that reviews hundreds of contracts in the background, and the dashboard badge only knows "busy" and "done." Users are confused when the job sits still without finishing.

In Claude Managed Agents (beta, header `managed-agents-2026-04-01`), such a job is a workflow run: one execution of a program that the agent writes to run many agents. The badge needs three values, because a run has three states: running, idle (meaning paused), and ended.

The first state can vary. A run normally begins as running when the agent starts it. If the agent starts it after the session's budget has already been reached, it begins as idle. The dashboard therefore shouldn't paint a new run as running by default. It should show running when `workflow_run.status_running` arrives.